A logistics company runs its shipment-tracking agents on self-hosted Claude Managed Agents. After an upgrade misbehaves, the operations engineer tries to go back to the previous release, but that release refuses the database that the upgrade migrated.

The fix is to restore a database backup. A restore replaces the deployment's database with a backup and starts the release that the backup came from. Rolling back an upgrade when the old release rejects the migrated database is the case that requires it.

The same procedure also works with no release change. The steps speak of an "old" release and a "new" release. In the logistics company's rollback, these are the earlier release and the upgraded one. If the engineer restores the database while staying on one release, both words mean the release that is running.